**Q: Are there organization settings that rule out Claude Ship even on an Enterprise plan?**

Yes, three of them. Claude Ship, the set of agents for GitHub pull requests, is for Team and Enterprise plans, but its agents aren't available to an organization that has any of these:

- Zero Data Retention enabled
- The HIPAA configuration applied
- Customer-managed encryption keys

The restriction covers all three agents: Code Review, which is generally available, as well as PR Steward and Claude Approvals, which are in public beta. Claude Approvals, the agent that checks pull requests against your approval policy, has more limits on top of these three. Clearing the list above therefore doesn't guarantee that you can use Approvals, so check its own limits separately.